A mid-conversation model switch on the Claude API produces preserved-thinking findings in two shapes. In the first, the conversation goes to a model that cannot read the `thinking` blocks written earlier, so the API drops them. That outcome follows from a routing decision and is not a bug in the harness. In the second, the switch causes the harness to edit the history, for example by stripping blocks or re-rendering `system`. That case is a harness bug and an ordinary prefix break: the content before a thinking block changed, and the switch was only the trigger.